A small veterinary group has no central login system for its staff, and Tomás, the practice manager, doubles as its admin. He wonders whether he can still set up a shared tool in Claude one time instead of walking each vet through it.

He may be able to, through Claude's plugin auto-connect, a beta announced on November 3, 2026. Admins on eligible Team and Enterprise plans can set up a plugin once, and an identity provider is not required. From then on, members whose email matches are connected automatically when they log in to Claude.

Tomás has two things to confirm first. His organization must be on an eligible Team or Enterprise plan, and the connector's provider must support auto-connect, because the beta works only with connectors whose provider does.